**`"code_execution_20260521"` as a caller string**

`"code_execution_20260521"` is accepted in a Claude API tool's `allowed_callers` field, which lists the contexts that can call the tool, and it is interchangeable with `"code_execution_20260120"`. The string does not need to match the code execution tool version declared in the request. A tool defined as below is satisfied by a request running either version, so Claude's code can call it through programmatic tool calling.

```json
"allowed_callers": ["code_execution_20260521"]
```